**The spend limits resource**

The spend limits resource of the Claude Enterprise Admin API (public beta, for Enterprise plans with usage credits enabled) consists of four endpoints:

```
GET    /v1/organizations/spend_limits/effective
GET    /v1/organizations/spend_limits/{spend_limit_id}
POST   /v1/organizations/spend_limits
DELETE /v1/organizations/spend_limits/{spend_limit_id}
```

Together they read each member's effective limit and period-to-date spend, and they set or clear a per-user override. The effective limit is the cap on usage credit spending that actually applies to a member, and an override is a limit written for one specific member.